**Q: My weekly distinct counts from the connector analytics API don't equal the sum of the seven daily values. Aren't range totals just daily numbers added up?**

Only some are. Rollup mode, which `starting_date` turns on for the Claude API's `GET /v1/organizations/analytics/connectors` endpoint (Claude Enterprise, `read:analytics` scope), sums addable counters across days. A distinct count is never summed where summing could double-count.

A field's range value is one of these:

- It is recomputed exactly over the window.
- It is approximate, with typical error under 2%.
- It is null.
- It is an exact per-day sum, for creation-event counts, whose per-day values cannot overlap.

Each field's own description says which applies. For example, `distinct_conversation_connector_used_count` is approximate in date-range mode and null on aggregated rows where a distinct count cannot be computed.